Validate Plugin Marketplace Repository is the Plugins API endpoint for checking a plugin marketplace that lives in a public GitHub repository. Its sibling, Validate Plugin Marketplace Archive (`POST /v1/organizations/plugin_marketplaces/validate_archive`), handles the other case: a marketplace directory uploaded as a `.zip`. A Claude Enterprise organization chooses between these two validation endpoints by where the marketplace content comes from, using the repository endpoint for public GitHub content.